Each morning Sofia, a data analyst, retypes the command that lets her talk to Claude Code, assuming it resets overnight. She is also setting up a second laptop and would rather configure it through a file.

The morning ritual is unnecessary, because Claude Code's voice dictation persists across sessions. Since plain `/voice` toggles dictation, running it again while it is on turns it off. Instead of running `/voice`, she can set dictation directly in her user settings file:

```json
{
  "voice": {
    "enabled": true,
    "mode": "tap"
  }
}
```

This enables dictation in tap mode, where one tap starts recording and a second tap sends the prompt. The second laptop still has to meet the requirements: authentication with a Claude.ai account and a local microphone.